**HubSpot `calls` object**

The `calls` object is the HubSpot engagement type found at `/crm/v3/objects/calls`. Six key properties are listed for it in the HubSpot CRM API endpoint reference of the `hubspot` plugin in anthropics/claude-tag-plugins: `hs_call_title`, `hs_call_body`, `hs_call_duration`, `hs_call_direction`, `hs_call_status` and `hs_timestamp`. The unit of `hs_call_duration` is milliseconds, and `hs_timestamp` is required whenever a call record is created.

```
GET /crm/v3/objects/calls/{id}?properties=hs_call_title,hs_call_body,hs_call_duration,hs_call_direction,hs_call_status,hs_timestamp
```